**Textbook passage: three ways to reach a profile, three different ranks**

A profile is a named configuration file that both the Anthropic SDK and the `ant` CLI read. How much authority it has depends on how it was selected.

The SDK accepts the first credential it finds in a five-step search. A constructor argument holding an API key, access token or credentials comes first and overrides everything else. `ANTHROPIC_API_KEY` or `ANTHROPIC_AUTH_TOKEN` follows, then `ANTHROPIC_PROFILE`, then the environment variables for Workload Identity Federation (WIF, the exchange of an identity provider's JWT for an Anthropic token), and finally the active profile.

**Named by variable.** `ANTHROPIC_PROFILE` holds third place. It loads `<config_dir>/configs/<name>.json`, wins over the federation variables, and loses to the two key variables. Naming a profile that does not exist ends the search with an error.

**Active by default.** The active profile is resolved from `<config_dir>/active_config`, with a profile named `default` as the fallback, and it is the last resort. In the `ant` CLI one more source stands in front of it: the project, workspace ID and location settings for Claude Models on Google Cloud (Anthropic managed). They rank directly after the federation variables, come from `--google-cloud-*` flags or `ANTHROPIC_GOOGLE_CLOUD_*` variables, and need only one of the three to be set. The CLI then obtains its credential from Google Application Default Credentials.

**Named by flag.** The `ant` option `--profile` stands outside the five-step order. With the latest version of `ant`, API requests that use a profile passed this way disregard `ANTHROPIC_API_KEY`, `ANTHROPIC_AUTH_TOKEN` and `ANTHROPIC_BASE_URL`. A leftover API key thus outranks `ANTHROPIC_PROFILE=staging-profile` in the SDK's order, yet is ignored under `--profile staging-profile`.